**Can I tell who created a Managed Agents memory store on Amazon Bedrock? I'd like to trace it back to something in AWS.**

Look at the `created_by` field returned by the beta endpoint `GET /anthropic/v1/memory_stores/{memory_store_id}`. In Anthropic's example response, it identifies an AWS IAM (Identity and Access Management) role through three keys. The `type` is `"role_actor"`, the `arn` is the role's Amazon Resource Name, and `role_id` is the role's ID:

```json
"created_by": {
  "arn": "arn:aws:iam::111122223333:role/ExampleRole",
  "role_id": "AROAEXAMPLEID",
  "type": "role_actor"
}
```

The ARN and role ID above are sample values. The `created_at` field in the same response gives the creation timestamp.